**Cloning two repositories into separate sandbox directories with Python**

To have `org/frontend` land in `/workspace/frontend` and `org/backend` in `/workspace/backend`, describe each clone in its own dictionary, repeating the address, the target directory and the GitHub token every time. Claude Managed Agents, which is in beta, receives these dictionaries as the `resources` argument of session creation in the Python SDK:

```python
session = client.beta.sessions.create(
    agent=agent.id,
    environment_id=environment.id,
    resources=[
        {
            "type": "github_repository",
            "url": "https://github.com/org/frontend",
            "mount_path": "/workspace/frontend",
            "authorization_token": "ghp_your_github_token",
        },
        {
            "type": "github_repository",
            "url": "https://github.com/org/backend",
            "mount_path": "/workspace/backend",
            "authorization_token": "ghp_your_github_token",
        },
    ],
)
```

Here `agent` and `environment` are objects created beforehand. Avoid tokens with broad access to your GitHub account.